**JSON parse errors when streaming tool calls from the Claude API**

*Q: I turned on streaming for tool use, and my JSON parser blows up on nearly every chunk. Is the API sending broken JSON?*

Nothing is broken, because each chunk is only a fragment. As described in the evaluation set of the Claude Cookbook's Retrieval Augmented Generation guide (July 2, 2024), a streamed tool use content block in the Claude API arrives as partial JSON strings carried by `content_block_delta` events. Your client has three jobs:

1. Accumulate the partial strings as the `content_block_delta` events come in.
2. Wait for the `content_block_stop` event, which signals that the JSON is complete.
3. Parse the assembled string, using Pydantic or the helpers in the SDKs.

Moving your parse step from the delta events to `content_block_stop` means the parser sees the whole object.